**I'm new to this. My MCP App's UI has an address like `ui://quickstart/dice`. How do I actually fetch it to see what my server sends back?**

You ask the MCP server for it, just as a host does. A `ui://` URI identifies a resource on the server, so you POST a `resources/read` request to the MCP endpoint and pass the URI in `params`. Include the headers `Content-Type: application/json` and `Accept: application/json, text/event-stream`. With the quickstart server running locally on port 3000:

```bash
curl -sS -X POST http://localhost:3000/mcp \
  -H 'Content-Type: application/json' \
  -H 'Accept: application/json, text/event-stream' \
  -d '{"jsonrpc":"2.0","id":4,"method":"resources/read","params":{"uri":"ui://quickstart/dice"}}'
```

The response holds the HTML that a host supporting MCP Apps renders in a sandboxed frame.